**Q: How strictly does the materials list have to line up with the lesson itself in `k12-lesson-plan-creation`?**

They must agree exactly, according to the skill's output contract in Anthropic's repository anthropics/k12-teacher-skills. Every item on the materials list is used by a named phase of the lesson. Every counted set matches its enumeration, so an entry reading "Picture cards, 18" lists 18 words. The check also runs from the student pages back to the plan. Whatever a student page has students use, whether a handout, cards, a manipulative, a source or a tool, is named in two places: in the plan's Materials and in the phase that uses it.